`download_id` must be a non-empty string in every download entry of the Claude API's browser use tool (`browser_toolset_20260801`). Download entries are the `download_started`, `download_completed` and `download_failed` items in a `browser_state` block's `state_changes` array. The identifier shares two further limits with `url`, `path` and `error`. Each of the four may be at most 4,096 characters long, and none may contain control characters or Unicode line or paragraph separators. An application that assigns short IDs such as `"dl-1"` meets these limits for the identifier, but still has to check the other three values.